# Images, coordinates and computer use on Claude Haiku 5.5

Applications that show Claude a screenshot or a photo through the Messages API depend on how the model handles image size. Images above a model's limits are downscaled, and those limits changed between Haiku generations. Claude Haiku 5.5 uses the high-resolution image tier, which downscales images above 2,576 pixels on the long edge or 4,784 visual tokens. Claude Haiku 4.5 and earlier Haiku models use the standard tier, with limits of 1,568 pixels on the long edge or 1,568 visual tokens.

Two consequences follow. The first is cost: a large image counts as more visual tokens on Claude Haiku 5.5, so an image of 2,000 by 1,500 pixels costs about 2.5 times as many visual tokens as on Claude Haiku 4.5. Estimates for image-heavy workloads need recomputing, along with `max_tokens` limits, since text also counts as more tokens and requests that omit `thinking` run with adaptive thinking.

The second consequence is accuracy. Code that rescales point or bounding-box coordinates has to use Claude Haiku 5.5's long-edge and visual-token limits. With other limits, such as ones left over from Claude Haiku 4.5, the coordinates can come out wrong, and no error signals the problem.

Computer use also needs a tool change. Replace `computer_20250124` with the `computer_toolset_20260801` toolset. Amazon Bedrock offers one more option, since `computer_20251124` also works there. A Bedrock deployment names the model `global.anthropic.claude-haiku-5-5` on `bedrock-runtime`, where a regional prefix can replace `global.`, or `anthropic.claude-haiku-5-5` on `bedrock-mantle`.